A large-scale evaluation might send Claude the same grading rubric ahead of every test case, so that only the end of each prompt differs. When such requests go through the Message Batches API, the shared beginning can be cached, which brings down both cost and latency. Hits are best-effort, because the batch's requests may be processed concurrently and in no fixed order. The feature that caches these shared prefixes is prompt caching.